**Concrete criteria matter when a judge gives a score, sure. But my Claude judge just picks between two answers, so a loose line like "rate helpfulness 1-5" is harmless there, right?**

The standard is the same in both setups. Whether a rubric is used pointwise (the judge scores one output) or handed to a pairwise judge (it picks the better of two), it should consist of concrete, checkable claims rather than vague scales. "Rate helpfulness 1-5" is a vague scale in either case.

Replace it with statements the judge can check against the text, for example:

- "The response cites at least one source from the context."
- "The response does not fabricate API parameters."

A pairwise judge may run without a rubric, but any rubric you give it should be written this way.